School timetables are built by an agent on a cheaper Claude model, which rates its own confidence after each step and calls a frontier Claude model when the rating is low. It often reports high confidence on exactly the schedules it gets wrong.

The arrangement is the advisor pattern: an executor model runs the loop and consults a stronger advisor on hard decisions. Gating the consult well requires a cheap signal. Asking the executor to recognize hard cases itself demands the very judgment it is missing, and a self-rating makes that request.

The developer needs an inexpensive trigger that does not rest on the executor's opinion, then has to measure how often consults happen. If the product has a checker that flags clashes, a single-model option is also worth pricing on the Claude API: run everything at low effort and re-run only failures at higher effort, counting the checker's cost and the doubled wall-clock time on failures.